WebMCP Evaluator provides three tools, according to its listing in the Claude marketplace: `evaluate_webmcp`, `get_credits` and `reload_credits`. The plugin as a whole reviews one public HTTPS page and produces a detailed build plan for making that page ready for AI agents. These three names are the plugin's own tools, distinct from the WebMCP tools that a reviewed page registers or that the plan recommends adding.